**Installing the MCP Registry publisher with Homebrew**

Homebrew users can skip the binary download when setting up the tool that publishes Model Context Protocol (MCP) server metadata to the MCP Registry, a service still in preview. The name to give Homebrew is the same as the name of the command, `mcp-publisher`, so a single line does the installation:

```bash
brew install mcp-publisher
```

The other supported route is a pre-built binary of the same tool.